**Seeing exactly what the AI changed**

A procurement manager wants Claude to rework a damages clause, but she needs to see each altered word and decide on it herself. Her habit has been to save a copy first and compare the two files by eye.

Tracked changes mode in Claude for Word (the add-in for Pro, Max, Team, and Enterprise plans) makes the second copy unnecessary. After she enters that mode, Claude's edits land as tracked revisions: the original text stays visible as a deletion and the new text appears as an insertion. All of it is reviewable in Word's native review pane, where each revision can be accepted or rejected.

She might ask, "Rewrite section 4.2 to cap damages at 12 months of fees, and make it mutual." She should then review every edit before accepting it.